**When the thing being tuned is itself generated**

A museum's visitor guide answers questions from an index of exhibits that Claude builds out of curator notes. The developer edits the index-building instructions, rebuilds, and the eval score rises. A colleague points out that two builds from identical instructions never come out quite the same.

The colleague has found the missing measurement. In a Claude cost-reduction search, a fixed prompt stays the same between runs, but a built index or wiki is a stochastic generation with variance of its own. That build variance has to be measured before any edit is judged. The tool is a no-change rebuild control: rebuild the index with nothing altered, run the eval on the result, and see how much the outcome shifts. The edited build's gain can then be compared against the movement that rebuilding alone produces.